# Briefing: the role of community leaders in claude-tag-plugins

**Governing document.** The duties below come from `CODE_OF_CONDUCT.md` in the GitHub repository anthropics/claude-tag-plugins. That file is an adaptation of the Contributor Covenant, version 2.0.

**Core responsibility.** Community leaders clarify and enforce the standards of acceptable behavior. When they deem behavior inappropriate, threatening, offensive or harmful, they take corrective action that is appropriate and fair.

**Authority over contributions.** The Code gives leaders both the right and the responsibility to remove, edit or reject contributions that are not aligned with it. It names comments, commits, code, wiki edits and issues, and it extends to other contributions as well. Leaders communicate the reasons for their moderation decisions when appropriate.

**Incoming complaints.** People may report abusive, harassing or otherwise unacceptable behavior to the leaders responsible for enforcement by writing to opensource@anthropic.com. According to the Code, all complaints "will be reviewed and investigated promptly and fairly." All leaders, in turn, must respect the reporter's privacy and security.

**Deciding consequences.** Once leaders deem an action a violation, they determine the consequence by following the Community Impact Guidelines. This part of the Code has a separate origin: it was inspired by Mozilla's code of conduct enforcement ladder. The guidelines set four levels, in this order:

1. Correction
2. Warning
3. Temporary Ban
4. Permanent Ban

Each level describes a community impact, meaning the kind of violation that it covers, and the consequence that goes with it.